**Q: I was under the impression that IP allowlisting by API is an Enterprise perk and that cost reporting is Console-only. Have I got that straight?**

Neither part is right. The Admin API's IP allowlist endpoints are open to both Claude Console (Claude Platform) and Claude Enterprise (claude.ai) organizations, and they're in beta for both.

Usage and cost reports are shared too. Either organization type can pull them from the Usage and Cost Analytics API. The real difference is that Claude Enterprise has a second option: the Claude Enterprise Analytics API also provides usage and cost reports for those organizations. Keep in mind that the two organization types authenticate with different Admin API keys, even where they use the same feature.